Before a board meeting, Adaeze, the director of a youth sports nonprofit, has four loose ends. She cannot recall in which meeting the van rental came up, she missed the details of one planning session, she needs to know who took on which task, and she captured a note to herself while walking to her car. Her meetings and notes are in Vibe AI, and the Vibe AI plugin for Claude lists a function for each need. It can search transcripts across meetings, which suits the van rental question because she does not know the meeting. It can get the summary and outline for any meeting, which covers the planning session. It can find action items and who owns them. It can also look up memos captured on the go, such as the note from her walk. She adds the plugin to Claude and asks for each.